**Which managed SSH connection wins when an `id` is repeated**

An administrator might define an SSH connection with the `id` `build01` in Claude Code's managed settings and another with the `id` `build01` in the Claude Desktop configuration. Users then see the Claude Desktop definition. Connections whose `id` values differ are all shown, whichever of the two locations holds their `sshConfigs` entry. The list where users see this result is Claude Desktop's environment picker.